The owner of a small architecture studio on a Claude Team plan has added a drawing-checklist plugin to the company marketplace. He wants it to show up for everyone without each designer hunting for it.

What controls this is the plugin's installation preference, which Owners and Primary Owners set as follows:

1. Open Organization settings > Plugins & skills and click the "Inventory" tab.
2. Find the plugin and click the menu button at the end of its row.
3. Click "Default access."
4. Under Install, select an option: Installed by default, Available to install, Not available or Required.

For his goal, "Installed by default" pre-installs the plugin while letting designers turn it off. A designer who doesn't see it right away hasn't hit a fault, because the change takes effect on each member's next session or plugin refresh.